Creating a vault credential with the Anthropic Terraform provider requires two pieces of information: which vault will hold it and how it authenticates. On the `anthropic_beta_vault_credential` resource, the vault's identifier goes in `vault_id` and the authentication configuration goes in `auth`, and both are required. Pointing an existing credential at a different vault is not an in-place edit. A new `vault_id` value makes Terraform destroy the resource and re-create it.

```terraform
vault_id = anthropic_beta_vault.example_beta_vault.id
```